Claude Models on Google Cloud (Google managed) receives requests on one of these Agent Platform hosts:

```text
aiplatform.googleapis.com
aiplatform.us.rep.googleapis.com
aiplatform.eu.rep.googleapis.com
{region}-aiplatform.googleapis.com
```

Whichever host is used, the URL path includes `.../publishers/anthropic/models/{model}`, so the model is named in the URL. The final part of the URL is either `:rawPredict` or `:streamRawPredict`, the latter being the streaming endpoint.